**I'm new to agents and I'm reading the Cookbook notebook on Claude API costs. What goes into the insurance agent's system prompt, and why is it so long?**

The system prompt of the Acme Insurance claims adjuster agent in "Cost Optimization on the Claude API" does three jobs. It assigns the agent's persona, it specifies the shape that responses should take, and it embeds a complete underwriting manual. That manual accounts for the length: it runs to roughly 12K tokens, is loaded from `assets/policy_manual.md`, and is included in full. Acme Insurance is a fictional auto-insurance company. The system prompt and the tool schema together form what the Claude Cookbook guide calls the agent's prefix, the fixed content present before any user turn, and the Python notebook measures its size with `count_tokens`.